High-quality, efficient output from an agent that works through a long task depends partly on what the surrounding harness does. Anthropic's managed option builds that support in: prompt caching, compaction and further performance optimizations are already part of it. A developer asking where Claude can run autonomously with caching and compaction included is looking for the harness of Claude Managed Agents, a beta product best suited to long-running and asynchronous tasks.